A knitting-pattern app wants the yarn field of its search function to contain a whole weight word and not a fragment of a longer one. The regular expression below is valid in the developer's tests, but the Claude API rejects the request once the tool has `strict: true`.

```
\b(lace|worsted|bulky)\b
```

The message contains `Unsupported regex feature in pattern field: ...`. It appears when a strict tool's `pattern` uses a regex feature that strict mode can't compile. The `\b` markers are word boundaries, one such feature. Backreferences and large `{n,m}` ranges are other examples, so the same error could come from a pattern that refers back to an earlier group or permits a very wide repeat count.

Simplifying the pattern resolves it, which here means removing both `\b` markers. Lookaheads, lookbehinds and syntax errors raise `Invalid regex in pattern field: ...` instead.